**An averaged table hides which cases failed. Can the Cookbook's Claude API cost notebook show me each eval run separately?**

Two helpers in the Claude Cookbook's Python notebook "Cost Optimization on the Claude API" cover that. `trial_header()` prints the column names, and `trial_row(label, trial, res, note="")` prints one line per eval trial:

```python
trial_header()
trial_row("baseline", 1, res)
```

Here `res` is one trial dict with `correct`, `n`, `per_task`, `turns` and `misses`. Each line shows config, trial, pass/n, requests, $ / task, $ / 10k tasks and misses. The 10k figure is the per-task cost multiplied by 10,000. Misses are joined with commas, and a dash appears when there are none. Any `note` you pass is appended in parentheses at the end of the line.